Five teams at a freight company write in five languages, and each one describes the shape of a shipment twice: once as a type in code and once as a hand-written JSON schema for Claude. The two copies keep drifting apart.

Structured outputs on the Claude API make Claude's response follow a schema, and the Claude SDKs accept a native type in place of raw JSON schema. What counts as that type depends on the language:

- TypeScript: a Zod schema
- C#: a class or record
- Go: a struct (in beta)
- Java: a class
- PHP: a class that implements `StructuredOutputModel`

From that type the SDK builds the JSON schema, and it parses the JSON that Claude returns back into the same type. Each team can delete its separate schema file and keep one definition of a shipment.